A product-catalog tagger forces a tool call on every turn, asks for structured output, and sets stop strings. When its developer copies a normal request, adds `"compaction": {"type": "summarize"}` and sends it to shrink a long session, the Claude API rejects it.

On-demand compaction (beta `compact-2026-09-04`) refuses a compaction request that carries any of these:

- `output_config.format`
- `stop_sequences`
- a `tool_choice` whose type is `any` or `tool`

The tagger sets all three, so all three have to be stripped from the copy before it is sent. The removal should be narrow. The compaction request still runs on the conversation's model with its `system`, `tools` and `thinking` settings and exactly the earlier request's `messages`, so the tool definitions stay while the forced tool choice goes.